# Who reported what: the results in the Solvely case study

Anthropic's customer case study on Solvely.ai, a company whose AI learning platform runs on Claude, gathers results from several parties. Sorting them by who made each claim shows what kind of evidence each one is.

| Result | Reported by |
|---|---|
| #1 education app on the App Store, rated 4.8/5 stars | The case study's key results |
| 5x increase in pair-coding productivity through AI-assisted collaboration | The case study's key results |
| Research, product design, and creative brainstorming faster by up to 8x | The case study's key results |
| Five-day tasks completed in one or two days | Solvely's product managers and designers |
| From 62% on a first physics midterm to a B average | An account of one physics student |
| From C to B+ within two months | An account of one AP Calculus student |
| Concepts needing three to five days with textbooks grasped instantly | Users, as relayed by co-founder Richard Zhang |

The two grade improvements are individual stories. The calculus student credited having each step broken down along with the reason for it.

The comprehension claim concerns Solvely's interactive features, which are powered by Claude Sonnet. Zhang added his own observation that users who engage with visualizations stay on the platform longer and ask more questions, which he linked to engagement and retention.

For the product managers and designers, the shorter turnaround allowed rapid iteration based on Claude's feedback.